Michael Moore, Anthropic's Cybersecurity Lead, gives three instructions for legacy systems that can't be rebuilt: isolate them, monitor them closely and put a date on their replacement. In his December 18, 2026 article "Seven security projects for defenders to start now," he adds that migrations once too expensive to justify are worth considering again. His reason is that models are increasingly efficient at reading old code, documenting it, writing the tests it lacks and ensuring a migration or rewrite passes the tests.